Hannah, a grant writer, opens Word on her home desktop and finds none of the chats, custom instructions packages, or connected tools that she set up on her work laptop.

Claude for M365 keeps chat history, uploaded skills, and connector registrations on each device. They are not synced between devices and not backed up on any server. Local storage does not mean that the contents stay put, because the add-in sends the contents of chat history and skills to the model endpoint when Claude uses them.

One exception helps her. A skill that she saves with **Save to claude.ai** is stored in her Claude account and not in `claude-local-skills`, the on-device store. That option appears only when the add-in connects to claude.ai with a Claude account. Chats and connector registrations have no such option, and a rebuilt or reimaged device loses them unless they are exported first.